What lets a language model such as Claude work through a lengthy, complicated prompt and respond to it? It needs room to look back over that text while writing. When the room is small, the model might be limited in handling longer prompts or in staying coherent as a conversation stretches on. When the room is large, it can process more length and more complexity. This working-memory capacity is known as the context window.